**Troubleshooting a Terraform read-through: only five EFS roles turn up**

**Situation.** You are reading the review-only Terraform file for a customer-held Amazon S3 bucket with Enterprise Frontier Safeguards (EFS) on Claude Platform. The outputs name seven role ARNs, but `aws_iam_role.anthropic` creates five roles.

**Cause.** `IngestRoleArn`, `ReadRoleArn`, `MaintenanceRoleArn`, `MediaErasureRoleArn` and `VerifyRoleArn` come from that resource. `TranscriptsRoleArn` and `ReviewRoleArn` come from a second one:

```hcl
resource "aws_iam_role" "transcripts_and_review" {
  for_each   = local.transcripts_and_review_roles
  depends_on = [aws_s3_bucket_policy.retention, aws_iam_role.anthropic]

  name        = "anthropic-efs-${local.role_digest}-${each.key}"
  # ...
}
```

The other four of the eleven outputs, `BucketName`, `BucketRegion`, `KeyArn` and `TemplateVersion`, do not point to roles.

**What to check in the second resource.**

1. It depends on the bucket policy and on the first five roles. A destroy of those five removes these two as well.
2. The attached policies are named `anthropic-efs-transcripts-<bucket_name>` and `anthropic-efs-review-<bucket_name>`.
3. The trust policy has two Allow statements: `AnthropicRolesAssumeWithExternalIdAndPurpose` for `sts:AssumeRole` and `AnthropicRolesNameTheirPurpose` for `sts:SetSourceIdentity`. Both require a matching `aws:PrincipalOrgID`, one of the role's `sts:SourceIdentity` values, a caller that fits the role's ARN pattern, and a caller that is not a role under a path. The absence of `sts:ExternalId` from the second statement is expected, because only the first checks it.
4. The third statement, `OnlyNamedRolesMayRemove`, denies `sts:AssumeRole` to `Principal = { AWS = "*" }` when `sts:SourceIdentity` equals the role's removal identity and `aws:PrincipalArn` is not among its removal callers (`ArnNotEquals`). Only those named callers can assume either role for removal.

The customer runs only the file from the **Connect storage** dialog box, not this copy.